**Do the system prompt and tools need separate token counting calls?**

*I've been counting messages, system prompt and tool definitions in three different requests and adding them up. Is that required?*

One request is enough. The Claude API's `POST /v1/messages/count_tokens` body can carry `messages`, `model`, `system`, `thinking` and `tools` together:

```json
{
  "messages": [{"content": "Hello, world", "role": "user"}],
  "model": "claude-opus-5-5",
  "system": [{"type": "text", "text": "Today's date is 2024-06-01."}],
  "thinking": {"type": "adaptive"},
  "tools": [
    {
      "name": "name",
      "input_schema": {
        "type": "object",
        "properties": {"location": {"type": "string"}},
        "required": ["location"]
      }
    }
  ]
}
```

Here `system` is an array of text blocks, and each tool has a `name` and an `input_schema`. The returned `input_tokens` value totals the messages, system prompt and tools. Which `thinking` types are accepted depends on the model.